Under **Encryption key** on the Claude Console's Data retention page, the workspace selected in the top dropdown menu shows its **Compartment ID**. The same value comes back from the Get Workspace endpoint in the `compartment_id` field. When you write the key policy for a customer-managed encryption key (CMEK) on Claude Platform on AWS from the sample, this value is what replaces the `<COMPARTMENT_UUID>` placeholder.